**Which links still ask before opening in Claude Desktop**

Email and phone links, punycode (xn--) host names, names that end in .internal or .local, and private IP addresses are examples of links that kept their confirmation after 2026-11-10. Most other website links lost it that day in Claude Desktop v5.1231.0, third-party deployments included, and it cannot be restored through any setting. The prompt concerned is the one titled "Open external link".